**Our weekly cron entry for the MCP tunnel on Claude Platform replaces the proxy's certificate every single week. Can it hold off until expiry is actually near?**

Yes. Add a threshold with `--renew-before`. That flag tells `setup renew-cert` to skip renewal when the existing server certificate has more than the given duration left. Its default is `0`, meaning always renew, which is why each weekly run produces a new certificate. With `720h`, the command is a no-op until 30 days or fewer remain, so the same weekly schedule becomes safe:

```bash
docker compose run --rm setup renew-cert --output=dir:/path --renew-before=720h
```

Replace `dir:/path` with your output directory, since `--output` is required outside a Kubernetes pod. MCP tunnels on Claude Platform are in research preview.